In the valuation reference of Anthropic's initiating-coverage skill, cost of equity comes from CAPM and cost of debt from a credit spread:

```
Cost of Equity = Risk-Free Rate + Beta × Equity Risk Premium
Cost of Debt = Risk-Free Rate + Credit Spread
```

The risk-free rate is the 10-year Treasury yield. Beta is a regression of stock returns against the market, or a comparable beta, and the equity risk premium has a historical average of ~5-6%. For debt, the reference uses the company's current borrowing rate or a rate implied from bonds, adjusted for credit rating if no bonds are outstanding.